**Q: I'm building on the Linear × Claude Managed Agents bridge in anthropics/claude-quickstarts. If an idle session has my agent ID, my environment ID and the right metadata keys, it must be one my bridge started, right?**

No. The session's `metadata` (`linear_session_id`, `linear_org_id`) tells the bridge where to reply, but it doesn't prove the bridge created the session. Anyone with credentials for the same Anthropic workspace can start a session on that same agent with routing values of their choosing. A handler that trusted those keys would post that person's text into your Linear issue using your token. Checking `session.agent.id` and `session.environment_id` is a useful first filter and nothing more, because agent IDs are not secrets. The quickstart in `managed-agents/linear` therefore only replies on routes it signed itself.